Halfway through sorting rider feedback on sticky notes, a bike-share design team finds that one pile holds most of the notes, three notes fit nowhere, and someone asks why the whole team must do this together. The synthesize-research skill in Anthropic's product-management plugin gives tips for affinity mapping, the collaborative method of grouping observations into clusters, and they cover all three points.

A cluster that grows too large probably contains multiple themes, so the team should split it. The three stray notes are outliers, which the skill calls interesting; not every observation should be forced into a cluster, so these can stay apart. As for doing it together, the skill holds that the process of grouping is as valuable as the output, because it builds shared understanding.